**Claude's connectors** is the Claude Tag tab where an admin adds the Stripe connector. The path is **Organization settings > Claude Tag > Claude's connectors**. From there the admin clicks **Add**, selects **Stripe**, fills in the fields of the connect form, and clicks **Connect** to save. The first credential added for a service here turns on in every workspace and channel when saved, so any narrower reach should be looked into before that last click.